Rate limits surface in two places when a Messages API request uses the beta advisor tool, which pairs an executor model doing the work with an advisor model giving guidance. If the executor is throttled, the whole request fails with HTTP 429. If the advisor is throttled, the request still goes through, and the `advisor_tool_result` block reports `error_code: "too_many_requests"`. The advisor has no separate allowance: direct calls to the advisor model and consultations made through the tool share one per-model bucket.